**Briefing: Where Legal Data Hunter's Documents Come From**

*Subject.* Legal Data Hunter, a plugin for legal research that appears in the Claude marketplace. Every statement below about provenance and coverage is Legal Data Hunter's own description of its database.

*Sourcing policy.* The rule is stated in one line: "Authoritative primary sources only, no scraped web copy." The database is thus presented as holding primary material and excluding text scraped from the web.

*Ingestion.* Legal Data Hunter says its documents come straight from official registries. It names the European Court of Human Rights, the Bundesgerichtshof, RIS, BOE, EUR-Lex and Légifrance, and it puts the number of further registries at 180+. Direct ingestion and the sourcing policy fit together, since the official registries are the origin that the plugin gives for its primary material.

*Kinds of material.* Three categories make up the stated coverage. The first is EU consolidated law. The second is case law from supreme and constitutional courts. The third is official doctrine. Where court decisions are concerned, the description specifies those two kinds of court.

*Stated aim.* An omni-jurisdictional database is one intended to reach across all jurisdictions, and Legal Data Hunter says it is trying to build the world's first legal database of that kind. That is phrased as an attempt in progress, not as something already completed.